Priya maintains an open-source library and wants an agent to look over her code every night. She has two worries: it might edit files while she sleeps, or it might stop at 3 a.m. waiting for someone to approve an action.

The Claude Cookbook's scheduled repository reviewer, built on the Claude Agent SDK for Python, addresses both in the options that its `review_options` function builds:

```python
READ_ONLY_TOOLS = ["Read", "Glob", "Grep"]
MODEL = "claude-sonnet-5"

options = ClaudeAgentOptions(
    cwd=str(repo),
    system_prompt=REVIEWER_SYSTEM_PROMPT,
    tools=READ_ONLY_TOOLS,
    allowed_tools=[f"Read(/{repo}/**)", "Glob", "Grep"],
    permission_mode="dontAsk",
    model=MODEL,
)
```

`cwd` places the agent inside the reviewed repository. `tools` decides which built-in tools exist, so the agent has no write tool. `dontAsk` never prompts and denies anything not pre-approved in `allowed_tools`. `REVIEWER_SYSTEM_PROMPT` is a string telling the agent that it runs on a schedule with nobody watching. Pinning `model` avoids the environment's default model, which can change over time.